A new administrator at a robotics company inherits a dozen Claude Platform workspaces and no handover notes. She wants to reconstruct which ones were set up or retired and which settings her predecessor switched.

The Claude Compliance API's activity feed records these workspace events. `platform_workspace_created` and `platform_workspace_archived` mark a workspace's creation and archiving. `platform_workspace_anthropic_human_review_updated` records that a workspace's Anthropic human review setting was enabled or disabled, with one type covering both directions. `platform_workspace_inference_data_retention_disabled` records that the zero data retention override was disabled for a workspace, and its counterpart `platform_workspace_inference_data_retention_enabled` records that the override was enabled.

```http
GET /v1/compliance/activities?activity_types[]=platform_workspace_created&activity_types[]=platform_workspace_archived&activity_types[]=platform_workspace_anthropic_human_review_updated&activity_types[]=platform_workspace_inference_data_retention_disabled
```

She keeps requesting pages until `has_more` is `false`.